Two answers are mandatory when the Finance Email Tracker listener, an example in the email-agent demo's UI State and Components Specification (anthropics/claude-agent-sdk-demos), has an AI agent classify an email: the boolean `isFinancial` and the number `confidence`. The remaining properties are defined but not required. They are `amount` (number), the strings `category`, `date` and `description`, and `type`, which is one of `"expense"`, `"income"` or `"other"`. This shape is the JSON schema that the TypeScript handler passes as `schema` to `context.callAgent`.

```typescript
required: ["isFinancial", "confidence"]
```